For nine days a bakery owner reads the same sales figure in his morning brief before noticing. The nightly file from his register software had stopped arriving, and nothing told him.

The build-connector skill in Anthropic's Small Business plugin warns about exactly this risk with a scheduled export, the build path where a system emails or drops a file on a schedule. "The failure mode is quiet," it says. If the export stops arriving, nothing errors, and the data just goes stale.

The remedy is a check that Claude is told to build in: if no file has arrived in longer than the expected interval, say so loudly. For the bakery's daily export, a gap of more than a day would set off that warning. The skill ranks failing loudly among its priorities, because silent failure is worse than no connector.